**Pause, unpause, archive or run: choosing a control for a Managed Agents deployment**

A scheduled deployment in Claude Managed Agents (beta, header `anthropic-beta: managed-agents-2026-04-01`) starts agent sessions on a cron schedule. Four endpoints control whether and when it fires, and they differ mainly in whether the action can be undone.

*You want the schedule to stop for a while.* Call `POST /v1/deployments/{deployment_id}/pause` (PauseDeployment). Scheduled triggers are suppressed, the action is reversible, and manual runs remain allowed.

*You want a paused schedule back.* Call `POST /v1/deployments/{deployment_id}/unpause` (UnpauseDeployment). The deployment picks up at its next scheduled occurrence. Firings that fell inside the paused period are not backfilled.

*You want the agent to run right now.* Call `POST /v1/deployments/{deployment_id}/run` (RunDeployment). The run starts immediately and has `trigger_context.type: "manual"`. It works whether the deployment is active or paused.

*You are finished with the deployment for good.* Call `POST /v1/deployments/{deployment_id}/archive` (ArchiveDeployment). This step is terminal: the schedule stops and the deployment becomes immutable.

| Action | Effect on the schedule | Reversible? |
| --- | --- | --- |
| `pause` | Scheduled triggers suppressed | Yes, with `unpause` |
| `unpause` | Resumes at the next occurrence | You can pause again |
| `archive` | Stops | No |

The costly confusion is between pause and archive, since both halt scheduled firings. If there is any chance that the schedule will be wanted again, or that its configuration will need editing, choose pause. In the Python and TypeScript SDKs these operations are `client.beta.deployments.pause`, `unpause`, `run` and `archive`.